**Q: I edited a Claude skill that I'd already published to my organization. I expected people to get the change automatically, like with shared skills, but they still have the old one. What do I do?**

Publish it again. On Team and Enterprise plans, a published skill, one submitted to the organization's library, is managed by your organization. That differs from a skill shared with specific people or groups, where recipients get your updates at next use.

To update a published skill, you publish the new version, and it goes through the same review as before. Everyone who uses the skill stays on the approved version until the update is approved.